For a delivery-van maintenance planner, the fleet manager wants a time next to each step that the agent completes. The developer has been stamping events with the laptop's clock on arrival, which looks wrong whenever a batch is read late after a reconnect.

Claude Managed Agents already supplies a timestamp. Every event on a session stream carries `processed_at`, an ISO 8601 value set when the event finishes processing. In TypeScript:

```ts
const stream = await client.beta.sessions.events.stream(session.id)

for await (const event of stream) {
  if (!('id' in event)) continue // live previews have no id
  if (!event.processed_at) continue
  console.log(event.processed_at, event.type)
}
```

The second check is needed because the field can be empty. For the client-sent events `user.message` and `user.interrupt`, `processed_at` is `null` while the event is queued behind earlier ones, and it is populated once the agent processes the event.